**New feature missing right after updating Claude Code. What should I try first?**

Start Claude Code again on the same machine. If the feature is flag-gated, meaning Claude Code turns it on through feature flags fetched from Anthropic, it can be missing in the first session after an install or upgrade and available on the next start.

This works only if the first session fetched the flags. Claude Code skips the fetch in some sessions, including ones on a third-party provider such as Amazon Bedrock or Microsoft Foundry (unless a host platform that embeds Claude Code sets `CLAUDE_CODE_PROVIDER_MANAGED_BY_HOST`), Claude apps gateway sessions, and sessions where a variable such as `CLAUDE_CODE_DISABLE_NONESSENTIAL_TRAFFIC` turns fetching off.